**How do I know whether my simple version is good enough?**

*I've got one Messages API request writing ticket replies. They look okay when I skim a few. How do I tell for sure whether I need something bigger?*

Run an eval, which is a test made of real inputs plus a way to grade what comes back. The eval is what tells you when to move from a simpler build on Claude to a bigger one.

For your tickets, it works like this:

1. Run the single request on real tickets from last month.
2. Grade every reply against your written description of a good reply.
3. Read the replies that missed, and note which kinds of tickets they were answering.

If you haven't written that description yet, do it first, since the grading depends on it.